Aisha administers spending for a market-research team. One long research session halted midway, and when she tried to give it a higher spending cap, the change was rejected.

The session belongs to the Managed Agents beta of the Claude API, and its `session.status_idle` event, returned by `GET /v1/sessions/{session_id}/events`, shows a `stop_reason.type` of `budget_reached`. That value has two possible causes. The session's tracked list cost may have reached its budget. Alternatively, the session's usage includes a model with no list price, which the budget cannot measure.

The usual way to continue is to raise the budget. If raising it is rejected because a model has no list price, the way forward is to remove the budget. When Aisha confirms that her rejection was for that reason, she removes the budget from the session so the work can go on.